**Q: I've avoided resuming Claude Code sessions that contain giant tables because it used to stall on me. Is that still how it works?**

That behavior belongs to older versions. Before v2.1.208, Claude Code rendered every row of a Markdown table in the terminal. Resuming a session that held a very large table meant re-rendering all of those rows, and the session could stall while that happened.

From v2.1.208 on, a table with more than 200 rows shows its first 200 rows and then a `… N more rows not shown` line. The full table remains in the conversation, and `/copy` still copies all of its rows. If you see this kind of stall on resume, check whether your Claude Code version is older than v2.1.208.